The Asset Library tag of the Zoom Contact Center API contains 12 operations, according to the inventory in the Zoom plugin for Claude. It manages two resources, assets and asset categories. Each one can be listed, created, fetched, updated with PATCH and deleted, using these paths:

```
/contact_center/asset_library/assets
/contact_center/asset_library/assets/{assetId}
/contact_center/asset_library/categories
/contact_center/asset_library/categories/{categoryId}
```